**Worked example: one shopping session, built on Anthropic's commerce agent patterns**

This illustrative session applies advice from "A guide to the anatomy of effective commerce agents" (Anthropic, September 2, 2026).

A shopper opens the assistant from a product page. That page's data is already in the session context, so a question about the product is answered with no extra turn.

The shopper then asks for several other items. The searches are independent, so the model, as prompted, issues them in parallel within one turn, and the results return in one user message as an array of tool results. Each `search_products` call goes to the retailer's existing search and ranking system, which holds years of tuning and signals the model never sees. Rows come back ranked and trimmed to the fields the model reasons with, without an image URL on every row. The agent's part is deciding which results fit the goal, how many to show and how to present them.

To display them, the model calls `present_products` with typed arguments. The server validates and enriches the call and emits an event, and the client renders it.

"The third one down on the left," says the shopper. The agent finds that item in the arguments of its last presentation call, which sit in the messages array. This succeeds only because the arguments were structured like the UI, in ordered rows and carousels; a flat list rearranged by the client would not match the screen.

Next, an availability query fails. The tool answers with "Include a product ID when querying availability" and not a generic 403, which gives the model an instruction to act on.

When the conversation is reloaded later, the components need no re-parsing, because tool calls are already stored in native format.